**Worked code: deciding what `scan_unavailable` means**

In the Claude Platform Plugins API, an `errored` content scan with `reason` `scan_unavailable` is ambiguous. Either this version's scan could not run, or scan results are unavailable at the moment. In the second case, every scanned version in the response reads `scan_unavailable`, including those whose scan is `completed`. Requests with the `ce-plugins-2026-09-01` beta see hyphens in place of underscores.

The caller rereads the version after a few minutes, lists the plugin's versions if nothing changed, and passes what it saw to this Python function:

```python
def next_step(changed_on_reread, changed_in_list,
              other_scanned_version_differs,
              limit_reached, ever_pass_or_warn):
    if changed_on_reread or changed_in_list:
        return "act on the new result"
    if other_scanned_version_differs:
        return "get a new scan"
    if not limit_reached:
        return "do not upload; read again in a few minutes"
    if not ever_pass_or_warn:
        return "get a new scan"
    return "try again later"
```

`other_scanned_version_differs` is true when another scanned version in the list does not read `scan_unavailable`, which shows that this version's scan could not run. `limit_reached` is a limit that the caller picks, such as 1 hour. `ever_pass_or_warn` is true if any version of the plugin has ever had a `pass` or `warn` scan.

"Get a new scan" is not an API request, and reading a version never starts one. For an organization-owned plugin in a `manual` marketplace, uploading the same files as a new version produces a scan. A retry in claude.ai, if offered, scans the waiting version or, when none is waiting, the served version, and no other. With neither route open, contact support.